Values can vanish silently when a Go program loads stored request JSON into an Anthropic Go SDK struct and then marshals it back out. An undefined key may be dropped, and so may an unknown variant of most unions. An explicit null is at risk on any field that is not a `param.Opt[T]`. The cause is that these structs were built for requests going out to the Claude API and only partly support round-trip deserialization. The affected types are the parameter types, identifiable by `Param` in the name, such as `MessageNewParams` and `ToolUnionParam`.